**A shorter thing to type**

Lucía ships a web app to a test server several times a day and is tired of typing `/deploy-staging` in Claude Code. She doesn't want to rename the folder that her teammates already know.

The frontmatter `name` field of the skill solves this. For a personal skill directory under `~/.claude/skills/` or a project one under `.claude/skills/`, `name` sets the command that the `/` menu shows and that you type. At the top of `.claude/skills/deploy-staging/SKILL.md` she writes:

```yaml
---
name: deploy
description: Deploys the app to staging
---
```

The menu now lists `/deploy`. The directory name still invokes the skill, so colleagues who type `/deploy-staging` lose nothing. One exception applies: `name` doesn't get the command if another command already uses that name. With no `name` field, the command is simply the directory name.